Marcus runs a two-person startup that makes scheduling software for tutors. He wants each tutor to connect an individual Zoom account to the product, and he needs to know which authorization approach that calls for and what to configure.

This is a user-level integration. The Zoom plugin in Anthropic's knowledge-work-plugins repository has a REST API environment variables reference that states the requirement: "User-level integrations require authorization code flow and `ZOOM_REDIRECT_URI`." That key holds the authorization callback URL, and it is required in User OAuth mode.

To fill it in, Marcus looks in Zoom Marketplace -> OAuth redirect/allow list and sets the URL as `ZOOM_REDIRECT_URI` in his `.env` file. He also needs `ZOOM_CLIENT_ID` and `ZOOM_CLIENT_SECRET`. `ZOOM_ACCOUNT_ID` is a different key, meant for server-to-server service integrations.